"Shorten your incident response time" is the seventh recommendation in Anthropic's post "Preparing your security program for AI-accelerated offense." Anthropic's reasoning is that exploits can appear within hours of a patch, so response processes that take days are too slow. Ideas offered under this heading include putting a model at the front of the alert queue, automating the bookkeeping around incidents, running a tabletop exercise for five simultaneous incidents, and establishing emergency change procedures in advance.